The `product` filter dimension on the Claude API's beta Get Skill Usage endpoint, `GET /v1/organizations/analytics/skills` (Claude Enterprise plan, `read:analytics` scope), limits results by product surface. Its value is one of `chat_cowork_unified`, `chat`, `claude_code`, `cowork` or `office_agent`. The value `chat_cowork_unified` is accepted only where Chat and Cowork unified is available. The filter is written as a `dimension:value` entry in `filter[]`:

```http
GET /v1/organizations/analytics/skills?filter[]=product:claude_code
```